Which of the agency's Claude projects saw activity yesterday? Deepa, who manages client accounts at a marketing agency, puts the question to her developer, and he discovers that two paths mention projects.

The Claude platform's beta organization Analytics API has two project endpoints:

```
GET /v1/organizations/analytics/apps/chat/projects
GET /v1/organizations/analytics/projects
```

The first is named Get Chat Project Usage and the second is named Get Project Usage. They are described in the same words: each returns per-project activity for a given day, with cursor-based pagination. The developer therefore handles both in the same way, requesting yesterday as the day and following the cursor through the pages until no projects remain. He tells them apart by name and path, since the chat one sits under `apps/chat` and the other sits directly under `/v1/organizations/analytics`.